Rhizome, offered as the Rhizome AI plugin in the Claude Marketplace, is described in its listing as an "AI Regulatory Coworker". By the listing's account, Rhizome researches a question comprehensively and bases its answer on facts that it can directly tie to its indexed health authority databases, which the listing counts at more than 130 (written as ">130").